Freelance auctioneers keep swapping headsets and webcams and bidding over shaky connections, so Jonas wants his Windows auction app to show volume levels, refresh its equipment menus and flag connection issues.

He finds what he needs in `IZoomVideoSDKDelegate`, the C++ event interface of the Zoom Video SDK for Windows. The Windows API reference in the Zoom plugin of Anthropic's knowledge-work-plugins repository lists five device callbacks and four network callbacks. `onMicSpeakerVolumeChanged` passes both volumes as unsigned integers. `onSelectedAudioDeviceChanged` and `onCameraListChanged` take no arguments, so after the latter Jonas can call the video helper's `getCameraList()` for the available cameras. On the network side, `onUserVideoNetworkStatusChanged` passes a status and a user, two callbacks concern proxies, and one reports a failed SSL certificate verification.

```cpp
virtual void onMicSpeakerVolumeChanged(unsigned int micVolume,
                                      unsigned int speakerVolume) = 0;
virtual void onAudioDeviceStatusChanged(ZoomVideoSDKAudioDeviceType type,
                                       ZoomVideoSDKAudioDeviceStatus status) = 0;
virtual void onTestMicStatusChanged(ZoomVideoSDK_TESTMIC_STATUS status) = 0;
virtual void onSelectedAudioDeviceChanged() = 0;
virtual void onCameraListChanged() = 0;

virtual void onUserVideoNetworkStatusChanged(ZoomVideoSDKNetworkStatus status,
                                            IZoomVideoSDKUser* pUser) = 0;
virtual void onProxyDetectComplete() = 0;
virtual void onProxySettingNotification(IZoomVideoSDKProxySettingHandler* handler) = 0;
virtual void onSSLCertVerifiedFailNotification(IZoomVideoSDKSSLCertificateInfo* info) = 0;
```